**agents-md mod: external `@` imports**

Under the agents-md mod, the Claude Code plugin that loads `AGENTS.md` as project instructions, an `@` import inside an `AGENTS.md` that points outside the working directory is honoured only on one condition: the approval that the engine asks for a `CLAUDE.md`'s external imports must already have been given. Without that approval the import is left out, just as a `CLAUDE.md`'s would be. The approval dialog itself is raised for `CLAUDE.md` imports alone. This applies in modes `claude-md-or-agents-md` and `claude-md-and-agents-md`.